**Finding out which machine a refused host key belongs to**

A host key that Claude Desktop refuses isn't necessarily the remote machine's. If a jump host sits between your computer and that machine, the key may be the jump host's. To find the owner, connect from a terminal on your own computer (PowerShell on Windows) and note the machine named in the message that `ssh` prints. Return to Desktop and retry once you have checked the key and `ssh` accepts it. A further refusal at that point is the signal to collect Desktop's logs.